After each set of quarterly results, a sell-side analyst refreshes his forecast models by hand. When his supervisor asks where an input came from, he often has to dig through old notes to reconstruct the answer.

Financial modeling is among the common uses of Claude for Financial Services, which generates and updates models with real-time data while maintaining full audit trails. That covers both of his problems: he can have Claude build a new model or update an existing one with current data, and the audit trail is kept for review. The data arrives through Model Context Protocol (MCP) connectors, which link Claude directly to financial data providers and return responses with source citations. To use them, his firm needs Claude for Financial Services and valid licenses to connect to its preferred providers.